**Got a 400 adding a user to an RBAC group. Which specific error codes can come with that status?**

Two codes specific to the Claude API's Add RBAC Group Member endpoint use HTTP status 400:

- `rbac_group_grants_owner_access`
- `rbac_group_owner_access_unconfirmed`

To see which one you received, read `error.details.error_code` in the response body, since the status alone is the same for both. Any method can also return the general HTTP errors, so a failed call won't necessarily carry one of these two codes. The endpoint in question is `POST /v1/organizations/rbac_groups/{rbac_group_id}/members`, part of the RBAC Groups API that is available to Claude Enterprise organizations only.